**One effort level for every request in a Swift app**

*How do I force the same Claude effort on all calls through Apple's Foundation Models framework?*

Set `fixedEffort:` when you create the `ClaudeLanguageModel` in Claude for Foundation Models, the beta Swift package. This example, where `auth` is your credential setting, pins Claude Opus 5.5 to `xhigh`:

```swift
ClaudeLanguageModel(name: .opus5_5, auth: auth, fixedEffort: .xhigh)
```

The pinned level applies to every request, and it wins over any per-request reasoning hint passed through the framework. Pick a level that your model accepts. If a request goes out with no effort at all, the Claude API falls back to the default level of the chosen model. That default is not the same across models, so don't assume one value holds everywhere.